**How to make a Python Claude tool loop fail loudly**

A manual streaming tool loop on the Claude API runs under `while True`, so it needs explicit exits for turns that cannot be used. These steps cover the exceptions for a loop written with the Anthropic Python SDK whose tools use eager input streaming, the `"eager_input_streaming": True` setting that sends inputs as they are generated.

**Step 1: bound the parse retries.** Tool JSON that the SDK cannot parse raises `ValueError` during stream iteration, and the turn is sent again. Count those failures around the streaming block:

```python
except ValueError:
    json_retries += 1
    if json_retries > 2:
        raise
    continue
```

Start `json_retries` at 0 and reset it to 0 after each successful stream. The third failure in a row then ends the loop, while scattered failures on separate turns do not accumulate.

**Step 2: let API errors through.** They are a different kind of exception from `ValueError`, so this handler neither catches nor counts them.

**Step 3: raise on a schema failure.** A `stop_reason` of `schema_enforcement_failed` reports output that never conformed to the schema. No tool should execute.

```python
if response.stop_reason == "schema_enforcement_failed":
    raise RuntimeError("output never matched the schema")
```

**Step 4: gate execution on `tool_use`.** After handling `pause_turn` (resend), `end_turn` and `refusal` (exit), responses without tool blocks (exit) and `max_tokens` (raise, since the input is truncated), place a final check before the code that runs tools:

```python
if response.stop_reason != "tool_use":
    raise RuntimeError(f"stopped early: {response.stop_reason}")
```

Any response that holds tool blocks but ended for a reason the loop does not handle now produces an error naming that reason.